**Keeping the environment secret off runners**

The environment secret is the credential that registers runners, the pods, VMs, or containers that take Claude Code sessions. In a self-hosted Agent Proxy setup, a separate part can hold that secret and start a runner whenever a session is queued with none available. As long as every runner starts on a host other than that part's own, runners don't get the secret. That part is the orchestrator, which is recommended though not required.